`allowed_inference_geos` is a workspace-level list that the API uses to validate inference geo pins in Claude Managed Agents (beta). A pin is the `inference_geo` value, `"us"` or `"global"`, in an agent's `model` object. The API compares it against the list at three points: when the pin is set, when a session is created from the agent, and on every turn of that session.